**Q: Seeing `access_denied` for a customer who swears he never pressed Cancel. How is that possible?**

Cancel is only one route to that error in Linked billing, the Claude API beta where a customer links their Claude organization to pay for your app's usage. When someone clicks **Cancel**, no connection is made, and your app receives `access_denied` once the browser comes back.

A second route could explain your customer's case. If he lacks the Admin or Billing role in every Claude organization that's eligible to link, the approval page has no organization to offer him. Going back to your app from there also delivers `access_denied`. Ask whether he was offered an organization and which role he holds. The error has other causes beyond these two, so neither explanation is guaranteed.